A climate analyst has a personal access key for a data site and asks her admin how she can store it in Claude, so that her analyses can use it without her digging it out each time.

Claude Science (beta) plugins list certain sites, and members can save their own API keys for those sites once an admin allows it. The admin goes to **Organization settings > Capabilities** and turns on **API keys for plugins**. After that, the analyst can save her key, provided that a plugin lists the site.

Saved keys work only for code that runs in the cloud. That is where Claude Science runs code by default, so her usual analyses qualify. Code that runs on her own computer or on a connected server or cluster can't use the saved key.